Agentic SOAR is the name Anthropic's Zero Trust for AI agents guide gives to the next generation of Security Orchestration, Automation, and Response (SOAR), the platforms that coordinate security tools and automate response work. What it adds is adaptive capability that responds to novel situations. According to the guide, this allows flexibility beyond existing playbooks and the adaptability to directly address malicious AI-driven attacks within seconds.